**We run Claude Desktop as a third-party deployment, and our people have history scattered across Claude.ai, other installs and the terminal. Can they pull it all in?**

They can, once you enable it. Claude Desktop v1.28929.0 (2026-08-11) added history import for third-party (3P) deployments. It is available when the setting `claudeAiImport.enabled` is `true`. In that release, users opened Settings > Import and could bring in:

- a Claude.ai data export,
- Cowork, Code, and Chat sessions from other Claude installs on the same computer, or from an app data folder they choose,
- terminal Claude Code sessions.

A later release, v1.30096.1 (2026-08-13), added a safeguard: an imported session asks the user to confirm once (Trust and resume) before Claude continues it for the first time.